**Q: My MCP client uses a URL as its client ID. The URL loads fine in my browser, yet the authorization server rejects it. What's going on?**

Loading it from your machine isn't the test that counts. When a Model Context Protocol (MCP) client identifies itself with a URL-based `client_id`, which points to a client metadata document, the authorization server must be able to fetch that URL from its own network. Check reachability from where the authorization server runs.

If the fetch works, look for a list of trusted client domains on the authorization server. Where such a list exists, it must include the host of the `client_id` URL. For `https://app.example.com/oauth/client-metadata.json`, that host is `app.example.com`.